**Q: What makes a finding "red" in the diligence-issue-extraction skill?**

A finding is red when it affects deal value or structure. The diligence-issue-extraction skill, part of the corporate-legal plugin in Anthropic's claude-for-legal repository, reads data room documents for an M&A deal and assigns each issue a severity. It gives three examples of red: a change of control that requires a major customer's consent, undisclosed material litigation, and a gap in IP ownership. This calibration applies only if the legal team's own house severity scheme is red/yellow/green, because the skill states severity according to the house scheme.